**A map-export task that nobody can pass**

Four prompt variants of a hiking-map agent built on the Claude API all score zero on the cases that export a trail as an image. The logs share one line: the rendering package is not installed in the test container.

A case that fails for every variant because a package is missing measures the environment and says nothing about the agent. An eval environment should be complete and functional, with the dependencies, fixtures (prepared test data) and reachable services that the task requires. Here the developer installs the package, confirms that the sample trail files exist, and checks that the elevation service responds from inside the container.

Deliberate obstacles are a different matter. If a case was written to test how the agent copes with an unreachable service, that gap is part of the task and stays.